Deleting a per-turn reminder from Claude API message history counts as a history edit. If a tool loop injects a reminder on one request and removes it on the next, the prompt cache, which matches on an exact prefix, misses from the position where the reminder used to be. On Claude Fable 5.2, Claude Mythos 5.2, Claude Fable 5.1, Claude Mythos 5.1, Claude Opus 5.6, Claude Opus 5.5, Claude Sonnet 5.6, Claude Sonnet 5.5, and Claude Haiku 5.5, the same edit also invalidates every thinking block that comes later.